**Q: Is adding Sign in with Claude just a coding job, or is there setup around it?**

Code is one step of six:

1. Choose a client type: confidential if the app has a back end, public for a desktop, mobile, or CLI app without one.
2. Create the OAuth app in the Claude Console.
3. Set up client authentication, for confidential clients only.
4. Write the sign-in code.
5. Test it.
6. Publish the app.

Factor its status into your planning. Signing in with Claude is a Beta Service, meaning prerelease software. Its endpoints, parameters, and behavior can change during the beta, and it might not be suitable for production use.